**Closing the terminal while sessions run**

After handing tasks to Claude Code background sessions, you can quit agent view, exit your shell, or begin a fresh interactive `claude` session, and the tasks continue. Only a machine shutdown among these kinds of interruption halts them. They keep working because no terminal is responsible for them: a separate supervisor process runs each one. Agent view, where you dispatch and watch these sessions, is in research preview.